**Briefing: defaults in the launch-your-agent skill and what overrides them**

Anthropic's launch-your-agent skill for Claude Code starts each Claude Managed Agent from a few standing choices, and its founder interview states when to depart from them.

**Number of agents.** The starting point is always a single agent. A `multiagent` coordinator with a roster of subagents is justified in three situations: specializations that are genuinely separable (different tools, credentials or models per role), fan-out over many independent items, or an escalation tier. The limits are depth 1, a roster of at most 20 and at most 25 threads. Even then, the single most valuable subagent is built first, and the coordinator follows once at least one subagent works alone.

**Model.** The default is the newest Opus-class model. The skill puts quality first on the grounds that runs still cost cents. It moves to a Sonnet-class model only when the founder explicitly wants cheaper or faster runs, and it uses `speed: fast` only when the founder asks about latency.

**Stopping and limits on behavior.** Question 6, "What must it never do?", treats two matters as defaults that need no discussion. The Outcome's `max_iterations`, 3 by default, bounds iteration and serves as the built-in stop condition. Behavioral never-dos such as "never contact anyone" are written into the `system` prompt. Cost gets one mention, that a run costs cents, and the flow has no spend-limit step.

**Memory.** Question 7 adds memory according to the founder's answer. An agent whose runs are independent has no memory store. One that should retain preferences, past decisions or a record of what it already processed receives a single `read_write` store on every session or deployment, with 2–3 starter memories seeded at launch.